The stakeholder-summary skill, in the commercial-legal plugin of Anthropic's claude-for-legal repository, matches its voice to the playbook that the underlying review memo was run against, either sales-side or purchasing-side. A purchasing-side summary tells the business owner "here's what we're getting and what we agreed to give up." A sales-side summary says "here's what we're selling and what we're on the hook for." The side should be noted at the top of the memo. If it isn't obvious there, Claude is told to ask the lawyer before summarizing.